To keep a skill file's text out of Terraform state, leave the file on disk and point to it from the `anthropic_skill` resource's `file` block. The beta Anthropic Terraform provider then records a hash and nothing more of the file. The argument that does this is `source`. Writing the text inline has the opposite result, since the whole file is saved in plain-text state, and that argument is `content`:

```hcl
file {
  path    = "my-skill/notes.md"
  content = "This text is saved in Terraform state."
}
```